# Worked Example: One Agent, Two Engagements

Suppose a Zoom Contact Center agent has two active engagements, A and B, and uses an app that holds a draft while the agent types. This example reviews a flawed version of that app against the four failure modes in "Contact Center App Lifecycle and Context Switching," a guide in the Zoom plugin for Claude.

The guide's starting point is that agents can switch between active engagements and that the app instance may stay alive while the visible context changes. It says that state held globally, instead of scoped to an engagement, results in data corruption and agent frustration.

**The app opens on A.** The flawed app waits until the agent has begun typing before it subscribes to engagement events. This is the failure mode the guide calls "Late event subscription after user interaction starts."

**The agent writes a draft for A.** The app has one draft object and uses it for every engagement, so the draft that holds A's text is also the draft for B. The guide lists a single shared draft object for all engagements as a design to avoid.

**The agent switches tabs to B.** The app wipes its data at that moment, although A is still active. The guide warns against hard cleanup on a tab switch and places cleanup at engagement end.

**The agent returns to A.** The developer expected a fresh process each time the app became visible, but the same instance may have been running throughout. Assuming that visibility equals process lifetime is the fourth failure mode.